**Making the guided demo agent forget**

Restarting the terminal does not erase what the Agent SDK workshop's guided demo agent remembers. With `ENABLE_MEMORY = True`, this Python agent on the Claude Agent SDK saves preferences through its `save_memory` tool and loads them again in later sessions. To wipe those saved memories and watch the agent forget them on its next run, either remove the `memory_store.json` file or use the workshop's reset command:

```bash
./workshop reset
```